**Q: Our help desk runs on Freshservice. Is there a way to work with it from Claude?**

Yes. The Claude marketplace on claude.com lists a plugin called Freshservice, and its purpose is to let users manage IT service requests, incidents and assets directly from Claude. The tagline on the listing reads "Manage tickets, assets, changes, and IT requests." The listing page has an "Add to Claude" link, which opens in a new tab. It also names the individual tools the plugin exposes, covering tickets, agents, assets, solution articles, onboarding and offboarding requests, and the service catalog.